The eval audit in `/claude-api hillclimb` is a checklist review carried out before a Claude-powered app is tuned against its eval. Its scope has three parts: the cases, the runner and the grader. The origin of the eval matters here. One that was produced outside the `/claude-api build-eval` flow has never been through these checks, so running without errors says nothing about whether it would pass them.